**Relationship dynamics card in the Cloverleaf integration for Claude**

The Cloverleaf integration for Claude can show the relationship dynamics between two to four people for a specific situation. The result appears as an interactive card. It covers three things: where the people align, where they may clash, and what each person needs. Cloverleaf, listed in the Claude marketplace, draws its insights from personality and strengths assessments that a team has already taken.